A bakery owner takes card payments at the counter, sells gift boxes online and wants to close out March. Her bank shows dozens of deposits, and she can't tell which ones came from which payment company or whether her books reflect them all.

Anthropic's Small Business plugin, in the GitHub repository anthropics/knowledge-work-plugins, has a skill for this called month-end-prep. It includes a Payment Processor Settlements Reference covering three processors: PayPal, Square and Stripe. For each one, it lists the settlement or payout fields to read and the quirks to watch for. It also gives the logic for matching processor deposits against QuickBooks bank deposits. In Claude Code, the plugin installs like this:

```bash
claude plugin marketplace add anthropics/knowledge-work-plugins
claude plugin install small-business@knowledge-work-plugins
```

The plugin assists with workflows but does not provide financial or tax advice, so she should review its outputs.